`getParams()`, `setMessagesParams()` and `pushMessages()` give access to the state of the PHP SDK's tool runner, the beta helper that automates tool calls for the Claude API. `getParams()` reads the state, and the other two modify it. When either setter is called inside the `foreach` loop, the runner skips its automatic append and the conversation continues from the modified state. `$getWeather` below is a tool defined earlier.

```php
$runner = $client->beta->messages->toolRunner(
    maxTokens: 1024,
    messages: [
        ['role' => 'user', 'content' => 'Give a detailed weather report for every major US city.'],
    ],
    model: Model::CLAUDE_OPUS_5_6,
    tools: [$getWeather],
    maxIterations: 10,
);

foreach ($runner as $message) {
    $params = $runner->getParams();
}
```